Savings of $150-200K a year, or 1-2 headcount, were one company's own estimate of the return on its AI tools, based on half of its team getting a 10% productivity gain. The cost side was about $20K per year for AI accounts, Claude included, across 25 people. These figures appear in Anthropic's customer case study of Section.